**Design note: Enterprise-managed authorization for Claude Enterprise connectors**

*Problem.* A connector gives Claude access to another application, and by default each member must connect their own account before Claude can act as them there. This step is called the member gate. Admins cannot complete it for anyone. The default suits most organizations, but it leaves an admin unable to guarantee that a connector scoped to a group is actually live for that group.

*Approach.* Enterprise-managed authorization (EMA) closes the gap by provisioning access centrally through the organization's identity provider (IdP), in place of account-by-account connection. Once a connector is enabled, everyone in scope gets it automatically on their first login.

*Permissions.* Under EMA, permissions are inherited from each person's existing IdP groups and roles. Separately, whenever Claude accesses a connector it inherits the member's own permissions from the connected service. A file, channel or record that the member can't access in that system is also closed to Claude through the connector.

*Limit.* EMA is available only for connectors whose provider has built support for it. An organization that adopts it should expect a mixed list, in which some connectors are provisioned centrally and others still go through the member gate. For each connector, record which path applies.

*What does not change.* Offboarding runs through the IdP in both arrangements. Whether access was provisioned by EMA or members connected their own accounts, the identity provider is where a departure is handled, so offboarding does not decide the choice between the two.